Claude in Chrome may not ask for confirmation on each file once it has been told to remove duplicates from Google Drive. For that reason, check the list of files it flagged for deletion before giving the instruction. The safer practice is to have the extension move files to the trash and then empty the trash yourself.